**When local transcripts last 30 days at most**

Some Claude Enterprise organizations have captured content from sessions on users' machines stored for no more than 30 days after capture, where the Compliance API's default for such local sessions would otherwise be 6 years. A custom conversation retention period can reduce the 30 days further, and it takes over only when it is the shorter of the two. This schedule belongs to organizations with HIPAA readiness enabled.